**Code review: sampling parameters in an upgrade to `anthropic` Python SDK 1.x**

This pull request upgrades a service from 0.x to 1.x. The service keeps sending API version `2023-06-01`, pins `claude-sonnet-4-6`, and runs an A/B test on temperature.

**Comment 1, the direct call.**

```python
client.messages.create(..., model="claude-sonnet-4-6", extra_body={"temperature": 0.2})
```

Approved. The `extra_body` dict is merged into the request JSON as written, which is how 1.x code keeps a setting that the method signature no longer has. The requirements hold here: version `2023-06-01`, a model that accepts `temperature`, and an experiment that needs it.

**Comment 2, the batch job.** The diff deletes `"temperature"` from each request's `params` dict in `messages.batches.create()` because the type checker complained. Please restore it. In 1.x the per-request `params` TypedDict no longer declares `temperature`, `top_p` or `top_k`, which explains the warning, yet the SDK forwards the key at runtime. These batch requests are part of the A/B test, so the key stays in `params`.

**Comment 3, the deleted test.** One removed test checked only that `top_k` passed through to the request. Rewrite it to assert on a parameter that still exists: `stop_sequences`, `metadata`, `service_tier` or `max_tokens`. Pass-through then remains covered.

**Comment 4, the planned model change.** A note in the diff mentions moving to Claude Sonnet 5. That model, like Claude Sonnet 5.5, Claude Sonnet 5.6 and Claude Haiku 5.5, rejects non-default values of the three sampling parameters, so the temperature experiment has to end with that move.